**Chat deletion and model training on Claude consumer plans**

Deleting a chat from chat history in Claude Free, Pro or Max affects model training as well as what the user sees. After deletion, Anthropic will not use that chat to train future models. Deletion does not withdraw the data from model training runs that are already in progress, and it does not remove the data from models that have already been trained.